**Desktop extensions for private databases and on-premises systems**

Desktop extensions can query private databases and APIs without VPN configuration. They can also connect to on-premises systems such as SAP, Oracle and custom applications. These extensions are installable packages for Claude Desktop, and each one runs a Model Context Protocol (MCP) server locally on the user's machine.